**From "be skeptical" to "check THIS specific thing"**

Telling a verifier to be skeptical in general differs from pointing it at one precise thing to test. Some verifier patterns, including #19 base-vs-derived and #22 mean-first, demand genuine mathematical judgment, and Opus is considered able to carry them out. For that reason the Opus tier runs twelve passes, each focused on a single pattern, as the best use of what the model can do. This is the rationale given for the Opus defaults in math-olympiad, Anthropic's Claude Code plugin for competition math with adversarial verification.